**Checking identity before the third-party OAuth flow begins**

A web-accessible Model Context Protocol (MCP) server that wants a third-party authorization code flow can block phishing by not handing out the third party's endpoint, such as `https://example.com/authorize?...`, directly. In its URL mode elicitation, which asks the user to open a link, the server points to a page of its own. Users move on to the third party and a normal OAuth flow only once that page has confirmed they are the person the elicitation was generated for. MCP 2026-07-28 presents this common but non-normative approach and calls the page, for example `https://mcp.example.com/connect?...`, the "connect URL".